Carlos runs a two-person online plant shop and has limited hours to make the site easier for disabled customers to use. He asks where to look first and what to repair first. Two tips in the accessibility-review skill answer him. The skill is part of the Design plugin in Anthropic's knowledge-work-plugins repository and audits designs and pages against the WCAG 2.1 AA accessibility standard.

On where to look, the skill says to start with contrast and keyboard checks, because these "catch the most common and impactful issues." On what to repair, it says to prioritize by impact: "Fix issues that block users first, polish later." Carlos would therefore begin by checking whether his text stands out from its background and whether the shop works without a mouse. If the checkout button cannot be reached by keyboard, that blocker goes ahead of any minor refinement.